How long a Claude response takes is shaped by the length of the prompt, the length of the output and the thinking effort in use. A model's label therefore cannot predict the timing of a particular request. It does rank models against the current lineup: Moderate for Claude Fable 5.2 and Claude Opus 5.6, Fast for Claude Sonnet 5.6, Fastest for Claude Haiku 5.5. This ranking is called comparative latency.